# The eight-month MCP release cycle

An MCP release cycle is the eight-month period that produces one release of the Model Context Protocol specification. It covers planning, Core Maintainer review and stabilization. Planning for the following release starts 2 months before the current release is published. As a result, consecutive cycles overlap by two months, and the releases themselves remain six months apart.